**The `hello-mcp` Compose service**

`hello-mcp` is an optional service that runs a minimal Python MCP server for testing MCP tunnels on Claude Platform (research preview). It is appended to `docker-compose.yaml`:

```yaml
hello-mcp:
  image: python:3.13-slim
  working_dir: /app
  volumes:
    - ./hello_server.py:/app/hello_server.py:ro
  command: sh -c "pip install --quiet mcp && python hello_server.py"
  restart: unless-stopped
```

The mounted script imports `MCPServer` from `mcp.server`, creates `mcp = MCPServer("hello-server")`, marks one function with `@mcp.tool()`, and starts with `mcp.run(transport="streamable-http", host="0.0.0.0", port=9000, stateless_http=True)`.